**Surely the naming rules only cover text?** *We renamed our refactoring tool's menu entry from "Claude Code Agent" to "Claude Agent". The loading screen still shows ASCII art that we copied from Claude Code as a tribute. It runs on Claude Managed Agents. Are we done?*

The rename was right, but the loading screen has to change too. For partners integrating Claude Managed Agents (beta), "Claude Agent" is an allowed label, while "Claude Code" and "Claude Code Agent" are both disallowed. The restriction extends past words: Claude Code-branded ASCII art is not allowed, and neither are visual elements that mimic Claude Code. A tribute copied from Claude Code falls under that rule whatever the menu says. Replace the art with a design from your own brand.